The AI Fluency Index that Anthropic published in February 2026 drew on a limited sample: Claude.ai users who held multi-turn conversations during a single week in January 2026. Anthropic said these users likely skew towards early adopters already comfortable with AI, so the results are a baseline for that population and not a universal benchmark. One week of data cannot show seasonal or longitudinal effects, and the focus on Claude.ai leaves out how people use other AI platforms.